Asking for a summary in the middle of a tool exchange doesn't work: while Claude's most recent turn is waiting on tool results, an on-demand compaction request (Claude API beta, header `compact-2026-09-04`) is rejected with a 400. Deliver the results first. Thinking blocks are another cause of 400 errors, on models with preserved thinking. When a thinking block in the compaction request fails the prefix check, your code should handle the error before compacting, and you can recognize it by the message wording `bound to a different conversation`.